**We'd like to run a nightly job through the Batch API, but our org is on Legacy ZDR. Is that allowed, and what happens to the data?**

The request isn't blocked. Claude API features marked "No" for legacy zero data retention (Legacy ZDR) accept requests unless the feature eligibility table says otherwise for that feature.

They are marked "No" because they are fundamentally stateful: the Batch API stores your jobs, the Files API stores your files, and code execution runs in persistent containers. Using one is a choice to step outside Legacy ZDR for that specific data, which then follows the feature's documented retention policy. For `/v1/messages/batches`, that is 29-day retention.

One exception affects batches: under EFS ZDR (Enterprise Frontier Safeguards, in beta) or with Anthropic Human Review off, the Batch API refuses new batches for some organizations.